**Planning a web-driving agent: can it be a Managed Agent on Haiku 5.5?**

*We'd like Claude Haiku 5.5 to click through supplier websites, and the rest of our stack is on Managed Agents.*

Haiku 5.5 is fine, but Managed Agents is not: the browser use tool isn't available there. The tool, declared as `browser_toolset_20260801`, lets Claude drive a browser that your application runs, so plan this agent outside Managed Agents.

The models that support it are:

- Claude Opus 4.8 and later
- Sonnet 5 and later
- Haiku 5.5
- Fable and Mythos models

An Opus release older than 4.8, or a Sonnet older than 5, falls outside that list.